**Q: We build a product on the Claude API and have lots of our own customers. How do I register one of them so requests can be tied to that customer?**

Call the Create User Profile endpoint of the Claude API, `POST /v1/user_profiles`. It registers one of your end customers and gives you back the ID that you then send on the requests you make for that customer. The endpoint accepts two optional headers, `anthropic-version` and `anthropic-workspace-id`. Every body parameter is optional too, so a request body can be as small as this:

```json
{
  "access_type": "application",
  "name": "Dana Okafor"
}
```

The response is a `UserProfile` object, and its `id` field holds the value to keep for that customer's later requests.